The Claude Enterprise Analytics API began reporting on the new projects experience on November 30, 2026. It delivers daily usage for these projects, in beta for Claude Enterprise organizations, through this request:

```text
GET /v1/organizations/analytics/projects
```

The classic project usage endpoint has a separate scope: it reports classic projects only, so it shows nothing about projects from the new experience.